**Interview practice: failure and trust in a Claude bash tool integration**

*"Claude asks, through `bash_20250124`, to read `/root/sensitive-file`. Who decides whether that happens?"*

A strong answer starts with the architecture. The bash tool on the Claude API is a client tool: Claude emits a `tool_use` block naming a command, and the application runs it. The application executes whatever is requested, so it should regard this command, like all others, as untrusted input.

*"The shell refuses. What do you send back?"*

The shell's message goes to Claude in a `user` message that continues the conversation:

```json
{
  "role": "user",
  "content": [
    {
      "type": "tool_result",
      "tool_use_id": "toolu_01A09q90qw90lq917835lq9",
      "content": "bash: /root/sensitive-file: Permission denied",
      "is_error": true
    }
  ]
}
```

*"Explain each field."*

`tool_use_id` identifies the call being answered. `content` describes what occurred. `is_error` set to `true` marks the tool call as failed.

*"What changes if the command doesn't exist?"*

The block keeps its shape and the text differs. The `content` becomes something like `bash: nonexistentcommand: command not found`, and `is_error` is again `true`.

*"Suppose no command failed, but the shell session itself broke."*

The same mechanism covers that case. A broken session is reported in a `tool_result` with the call's `tool_use_id`, a message stating what occurred, and the error flag. A weak answer drops the result or returns the message without `is_error`, which leaves the call unmarked as a failure.